A university IT officer wants staff to have Claude both in their email and in their documents, and she has settled which settings are the same for everyone. Now she needs the files to upload.

The `claude-for-msft-365-install` plugin generates one manifest, the XML file that configures the Claude Office add-in, per Office host. The `office` host covers Excel, Word and PowerPoint, and Outlook has a separate manifest. The org-wide values are passed as `<key>=<value>` pairs:

```bash
node "${CLAUDE_PLUGIN_ROOT}/scripts/build-manifest.mjs" office  manifest.xml         <key>=<value> ...
node "${CLAUDE_PLUGIN_ROOT}/scripts/build-manifest.mjs" outlook manifest-outlook.xml <key>=<value> ...
```

Since she wants both hosts, both commands run. Each resulting file is then validated:

```bash
npx -y office-addin-manifest validate manifest.xml
npx -y office-addin-manifest validate manifest-outlook.xml
```

These commands call `node` and `npx`, so Node.js must be installed. Values that differ per user stay out of these files and go to the setup wizard's per-user config step.